**Calling Delete Plugin with curl**

Delete Plugin, the Plugins API endpoint for permanently removing a Plugin in a Claude Enterprise organization, can be called from the shell:

```bash
curl https://api.anthropic.com/v1/organizations/plugins/$PLUGIN_ID \
    -X DELETE \
    -H 'anthropic-version: 2026-10-21' \
    -H "Authorization: Bearer $ANTHROPIC_API_KEY"
```

`$PLUGIN_ID` holds the Plugin's ID, which is prefixed `plugin_`. `$ANTHROPIC_API_KEY` holds an Admin API key with the `write:plugins` scope. The command deletes the Plugin and every version it holds.